# Worked example: redoing token estimates from Claude Opus 4.5 to Claude Opus 5.6

A team runs a report-analysis service on Claude Opus 4.5. A typical request holds 10,000 tokens of text, one large scanned chart and a 600-token reusable prompt. The team wants token figures for Claude Opus 5.6.

**Text.** The tokenizer, which splits text into tokens, differs from the one on Claude Opus 4.6, 4.5 and 4.1. Identical text can need up to about 35 percent more tokens, so the upper estimate is about 10,000 × 1.35 = 13,500. The team adds headroom to `max_tokens`, to its compaction (beta) triggers and to its cost model. It then compares its client-side estimator with the results of token counting.

**Image.** Claude Opus 5.6 applies high-resolution image support automatically. The long-edge limit moves from 1,568 to 2,576 pixels, and the visual token limit moves from 1,568 to 4,784. Dividing 4,784 by 1,568 gives roughly 3, which matches the rule that a full-resolution image can consume about three times the tokens. For charts whose fine detail doesn't matter, the team downsamples before sending.

**Caching.** The minimum cacheable prompt is the shortest prompt that prompt caching accepts. It falls to 512 tokens on Claude Opus 5.6, which is lower than on Claude Opus 4.8, 4.7, 4.6, 4.5 and 4.1. The 600-token prompt clears that minimum, and the lower threshold requires no code change.

**Context window.** The window grows from 200k tokens on Claude Opus 4.5 to 1M on Claude Opus 5.6, and no beta header is involved.

| Item | Claude Opus 4.5 | Claude Opus 5.6 |
|---|---|---|
| Report text | 10,000 tokens | up to about 13,500 tokens |
| Visual token limit | 1,568 | 4,784 |
| Long-edge limit | 1,568 pixels | 2,576 pixels |
| Context window | 200k | 1M |